A junior analyst receives a spreadsheet of crypto addresses from her manager with the instruction to name them and load them back into the system. She sees two tabs and is unsure which one to edit. The workbook came from the `tres-export-3rd-party-contacts` skill in the TRES Finance plugin, and each tab has its own job. "Contacts" is the import-ready sheet. It matches the TRES contacts template, with the columns Contact Name, Contact Address and Contact Tag; she fills in the blank names and tags there and then imports that sheet back into TRES. "Address details" holds enrichment data for reference: the network, transaction counts and fiat volumes for each address. She reads that tab to work out who an address belongs to, and writes her answer in "Contacts".